**Q: I gave the prospect-intake skill eight statements at once. Does Claude work through them one at a time?**

No. In Anthropic's Claude for Financial Advisors plugin, Step 2 (Clean the Files) of the prospect-intake skill tells Claude to dispatch one `claude-for-financial-advisors:statement-extract` subagent per file, all in a single message, so the files are read concurrently. A subagent here is a helper that reads one file and returns its record. Eight statements mean eight calls in the same response, each of this form:

```
Agent(claude-for-financial-advisors:statement-extract)
```

Every call runs in the foreground, with `run_in_background: false`. That setting makes each record arrive as its call's result within the same turn.